**Agents on our self-hosted Claude Managed Agents server fetch very long web pages. Can I cap how much of each page reaches the model?**

Yes, with `web_tools.max_content_tokens` (`CMA_WEB_TOOLS__MAX_CONTENT_TOKENS`). It sets the largest number of tokens from one fetched page that the `web_fetch` tool hands back to the model. The value is in tokens and applies to each page, and the setting has no default.

One side effect to know about: setting any other `web_tools` setting changes the default of `web_tools.enabled` from `false` to `true`, so adding this cap turns on `web_search` and `web_fetch` unless you've set `web_tools.enabled` to `false` yourself.